**Supplying a meeting passcode to a Zoom Meeting SDK app**

A Zoom meeting's passcode can be read from the meeting invite details or retrieved through the Meetings API. For Zoom Meeting SDK apps, the partner-built Zoom plugin for Claude, kept in the anthropics/knowledge-work-plugins GitHub repository, gives the passcode its own environment variable, which is conditionally required rather than always required. The plugin's meeting-sdk skill names that variable `ZOOM_MEETING_PASSWORD`.